A scheduled task in Claude Desktop can run a Claude in Chrome workflow automatically, for example a monthly Google Drive cleanup. Create the task with the same prompt used for the cleanup, add a line asking Claude to use Claude in Chrome, and set the task to require your computer. It works only while the computer is awake with both Claude Desktop and Chrome open. Claude notifies you when there is something to review.